**Query sequence: a known contact in Common Room's contact-research skill**

This is the order of calls that the contact-research skill, from the Common Room plugin in Anthropic's knowledge-work-plugins repository, lays out for a person who has a Contact record.

**First, find the record.** Claude queries Contact with `commonroom_list_objects`. The most reliable filter is `memberEmail` `eq` the full email address. Given a name and company, it combines `fullName` `like` the name with `companyWebsite` `eq` the company's domain. Given a name alone, it uses `fullName` `like` the name, and multiple matches produce a brief list and a question about which person is meant.

**Second, check the catalog.** A call to `commonroom_get_catalog` shows which Contact properties this workspace has.

**Third, request properties.** Claude calls `commonroom_list_objects` again with only the `properties` the question needs. Several carry specific rules:

- `leadScores` is reported as a raw score or percentile and never as a label.
- `recentActivities` holds what the contact did, newest first, and not what the user's team did.
- `recentWebVisitsNumber` and `recentWebPages` give the visit total and the top 5 pages for the last 12 weeks.
- `jobChangeDate` and `previousCompany` reveal a job change, with the new company's `domain` found in `currentCompany`.

**Fourth, run follow-up queries where they apply.** A set time window, which defaults to the last 60 days, calls for a query on Activity with `contactId`, `activityTime` and `activityIsUserInitiated` true. A job change by someone who was a champion calls for a check on the new company: its owner, customer status and open opportunity if it is in Common Room, or its record in Common Room's Prospector data if not. Claude then rates that company's fit against the company context, meaning what the user's company sells and to whom.